# Preflight Checklist: Before Your First Claude Tag Bundle API Call

Run through these checks before writing code that attaches a Bundle, which is a named set of access (connectors, repositories, plugins, credentials, domains) that Claude uses in Slack.

**1. Confirm eligibility.** The Claude Tag API is a beta limited to Claude Enterprise organizations. Its beta header is `experimental-claude-tag-2026-10-21`.

**2. Check the key.** `ANTHROPIC_API_KEY` must hold an Enterprise Admin API key, and the scopes it needs depend on the job:

| Job | Scope |
|---|---|
| Reading, such as listing Bundles | `read:claude_tag` |
| Making changes, such as attaching a Bundle | `write:claude_tag` |

A script that looks up a Bundle and then attaches it does both jobs, so it needs both scopes.

**3. Make sure the Bundle exists.** An organization owner or Claude Tag admin can create it in claude.ai. If it later has to be deleted, claude.ai is the only place to do that.

**4. Make sure the destination is set up.** A Slack channel or workspace gets an ID in the Claude Tag API only after it has been set up in Claude Tag. Attaching never performs that setup, so a channel that isn't set up has no ID to attach to.

**5. Decide which edits the script owns.** The API attaches and detaches Bundles. It also changes parts of a Bundle, among them the instructions for Claude, the GitHub repositories, the plugins that load, the credentials for outside services, and the allowed and blocked domains. List the ones you plan to automate, and leave deletion off that list.